When one group of parallel tool calls from Claude mixes a tool that the application executes with a tool that Anthropic executes, the client side goes first. The Claude API returns control without having run the server tool, waits for the application to send back its client tool results, and only then executes the server tool. An application recognizes this state by two signs in the response: `stop_reason` is `"tool_use"`, and a `server_tool_use` block appears without a matching result block.